**The `contact_center` prefix on address book scopes**

`contact_center` is the product prefix on granular OAuth scopes for Zoom Contact Center address books, as in `contact_center:read:address_book:admin`. The Zoom plugin's granular scopes reference lists these address book scopes at a single level, `:admin`. Its Conference Room Connector (CRC) scopes are treated differently: the reference shows them with both `:admin` and `:master`, for example `crc:read:room:admin` and `crc:read:room:master`.